**Saw `dreaming-2026-04-21` in a pull request. Is that a model version or something?**

That string is a beta header value. On Claude Platform, beta headers are the way to reach experimental features and new model capabilities before they become part of the standard API: you send the header, and the request opts in to the feature.

This particular one belongs to dreams in Claude Managed Agents, a research preview feature in which Claude reads a memory store and past session transcripts and produces a reorganized store. Dream endpoints require it. The model is a separate choice, passed as the `model` parameter when the dream is created, for example `claude-opus-5-6`. In SDK code you may never see the header, because the SDK sets it on each dream call.